A Claude Managed Agents session can stop working for several reasons: a tool call needs approval, a custom tool result is outstanding, the agent wants the next message, or the session budget has been reached. Anthropic reports all four situations to a subscribed HTTPS endpoint with one webhook type, `session.status_idled`. Receiving it therefore does not prove that the agent merely wants another message. Sessions that use async tools have a gap in coverage: a call waiting on your side may produce no such webhook.